`joinMeeting(config)` and `startMeeting(config)`, methods of the Zoom Meeting SDK React Native wrapper, each return `Promise<number>`, a promise that resolves to a number. `updateMeetingSetting(config)` and `cleanup()` behave differently: the Wrapper API Reference in the partner-built Zoom plugin for Claude declares both as `void`, so they give back no value and no promise.

```ts
joinMeeting(config): Promise<number>
startMeeting(config): Promise<number>
updateMeetingSetting(config): void
cleanup(): void
```